**We've used Hubstaff for a while, and my understanding is that its Claude plugin only reports productivity trends. Is that the whole of it?**

No, productivity trends are one of four uses that Hubstaff's Claude marketplace listing gives for the Hubstaff MCP server. According to the listing, users can analyze productivity trends, identify workload imbalances, surface operational insights, and interact with Hubstaff data through natural language and agent workflows. Spotting where work is unevenly distributed therefore falls within the described scope, as does drawing out insights about operations. The last item concerns how the data is reached: by natural language, and also through agent workflows.